**`check_jti`: what is it for?**

*Spotted this on our federation issuer. Purpose? Safe to disable?*

It provides replay protection in Workload Identity Federation, the feature that exchanges your identity provider's JWT for a short-lived Claude API access token. By default, an identity token that carries a `jti` claim is single-use: after one exchange, presenting it again fails with the reason `jti_reused`.

Disabling it is a last resort, meant for a token source that cannot rotate often enough. The setting belongs to the issuer, which is the registered identity provider, so turning it off removes replay protection for every federation rule on that issuer. An issuer with five rules loses the check on all five. Try first to supply a new JWT for each exchange.